Each morning Oskar opens his team's issue tracker, copies a ticket's text, and pastes it into Claude Code before asking for a fix. He would rather mention the topic and have the ticket looked up for him.

Claude Code can find a ticket and open a pull request that implements it, with one requirement: the issue tracker must be added as a claude.ai connector or as an MCP server. Either route satisfies the need. With the tracker connected, Oskar sends:

```text
find the ticket about the login timeout in our issue tracker and open a PR that implements it
```

The ticket is identified by its subject, the login timeout, and Oskar substitutes the topic of his own ticket. He should add the connector or MCP server first, because this prompt depends on it.